A freelance web developer, Hana, sees a colleague's screenshot of this Claude Code message and wonders when it will reach her:

```text
We're changing auto mode to no longer charge for classifier requests in Claude Code. However, this session isn't eligible.
```

The notice belongs to auto mode, where a classifier checks actions such as shell commands and network requests before they run. It means the server's checks aren't reaching that session, so Claude Code is making its own classifier requests instead.

Hana is on a Max plan, so the notice won't reach her. Claude Code users on a Pro, Max, Ultra, or Team plan never see it.